**Why a user still sees Claude Code after access was restricted**

Suppose a Claude Enterprise admin limits Claude Code to an "Engineering" group so that everyone else has only Chat and Claude Cowork, yet a salesperson can still open Claude Code. One cause to check is that person's organization role. Members on the built-in User role retain every surface enabled for the organization. Group-based gating is delivered through the custom roles assigned to each group, and it applies to a member only once their organization role is Custom.